Context window compression is a risk for data held only in memory during a research workflow. To guard against it, one earnings preview skill instructs Claude to save the raw output of every MCP tool call to a file right after that call returns and before moving on. The files go in `/tmp/earnings-preview/`, a directory created with `mkdir -p /tmp/earnings-preview` when Phase 1 begins. The S&P Global plugin's `earnings-preview-single` skill calls this its Intermediate File Rule.